Three follow-up offers is the maximum after a weekly growth brief in Anthropic's Small Business plugin, and none may repeat something the owner already turned down that session. The lead offer is the most relevant next step, given with its exact trigger phrase; when the list of quiet customers is worth working, that is usually "win back quiet customers" (`/reactivate`). At most two others come from the router's table, for example "who should I call?" (`lead-triage`) or "what should I promote?" (`content-strategy`). The marketing-monday skill places these offers after a one-line recap of the headline and three actions.